Claude can use a Model Context Protocol (MCP) server's tools only once the client describes them in its request. A Ruby client builds one hash per tool, `{ name: tool.name, description: tool.description, input_schema: tool.input_schema }`, and sends the list along with the messages. To show the user what the server offers, it can print the names alone:

```ruby
tool_names = @mcp_client.tools.map(&:name)
puts "\nConnected to server with tools: #{tool_names}"
```

Both uses draw on `tools`, a method of a connected `MCP::Client` in the `mcp` gem.